**Design note: adding an attack surface analysis to our security work**

*Proposal.* Run an attack surface analysis with the Claude Security plugin in Claude Code, in addition to our regular scans. The attack surface is the set of parts of a project that an attacker can reach. The analysis examines those parts and proposes changes to make that set smaller.

*Why scans continue.* A plugin scan looks for vulnerabilities, and the analysis doesn't replace it. The analysis looks for three other things:

* Code that is reached under the default configuration although no default feature uses it
* Sensitive code that can be reached before login or without any action by a user
* Combinations of options that turn off a security feature silently

*How to run it.* Start Claude Code at the repository root, in auto mode where it's available, and enter:

```text
/claude-security:attack-surface-analysis
```

*Cost and constraints.* An analysis may run for a long time and consume a significant number of tokens. Claude Code has to stay open until it ends, and during that time nobody may commit, switch branches, or edit files in that checkout. The person who runs it should therefore pick a time when the checkout isn't needed for other work.

*Output.* The report is written to `CLAUDE-SECURITY-<timestamp>/CLAUDE-SECURITY-RESULTS.md`, inside the folder where Claude Code was started. When the analysis produces patches, `attack-surface-patches/PATCHES.md` beside the report describes them.

*Follow-up.* Both the findings and the patches count as untested until someone checks them, so a developer verifies each one before we act on it.